The `message_start` event fires exactly once, as the first event of a Claude Messages API stream, and its payload is the message metadata. Its counterpart, `message_stop`, also fires once, as the last event, and marks the message as complete. For the `stop_reason` and the token usage, read `message_delta`, the event for message-level updates. Over raw HTTP the three arrive as Server-Sent Events:

```
event: message_start
data: {"type":"message_start","message":{"id":"msg_...","type":"message",...}}

event: message_delta
data: {"type":"message_delta","delta":{"stop_reason":"end_turn"},"usage":{"output_tokens":12}}

event: message_stop
data: {"type":"message_stop"}
```